**What is the MCP Filesystems Working Group actually for?**

Its job is to line up MCP Resources with general filesystem semantics. The goal in its charter is that a Model Context Protocol client gets one interface for discovering, retrieving and modifying filesystem-shaped resources, whichever source they come from, and can use that interface efficiently. The group will work out which filesystem semantics suit MCP and then write one or more Extensions Track SEPs that apply those semantics consistently to Resources. The charter describes work to be done, so the operations it discusses are planned deliverables of the group.